Giulia is a freelance developer who signs in to Claude Code with an API key. Halfway through a long terminal session, she would like to carry on with the same work in the desktop app.

Claude Code 2.1.347 added two ways in for people signed in with an API key or a Console account. Inside a session there is a slash command:

```
/desktop
```

From the shell there is a flag:

```bash
claude --desktop
```

The `/desktop` command asks before it copies the session to Claude Desktop, so the copy does not happen until Giulia has been asked. She types `/desktop`, reads the question and agrees. A colleague who signs in with a Console account can use the same command and flag.